An IT administrator at a publishing house, Devon, would like the inference data from his teams' Claude API use to be written to a bucket that lives in the company's own cloud account. The beta feature that matches this is External Storage in the Claude API. External Storage is a storage bucket in the organization's own cloud account, and Anthropic writes inference data to it from each Workspace that the storage is attached to. If Devon's storage is attached to the editorial Workspace and the marketing Workspace, data arrives from both.

The API represents such a bucket as a `BetaExternalStorage` object. While the storage is pending, Devon can verify it and make it available with the beta method `POST /v1/organizations/external_storage/{external_storage_id}/activate`.